When a coder knows a disease name like "myocardial infarction" but not its code, or wants to browse a family from a prefix like "E11" (Type 2 diabetes) or "0DT" (gastrointestinal resection procedures), Claude's ICD-10 connector handles the request with `search_codes`. Exact codes work as input too. Category headers, which group codes and cannot be billed, are excluded from description searches by default, so those results contain only HIPAA-valid codes.